Before rolling out a parts-lookup chatbot, an auto repair chain's lead developer wants to know whether company IT has any say in opening the Claude Console. It does. For Claude Models on Google Cloud (Anthropic managed), Google treats the Claude Console as a third-party app.

The setting to ask about is **Unconfigured third-party apps**. The Google Workspace or Cloud Identity administrator controls it in the Google Admin console at **Security > Access and data control > API controls > Settings**. With any value other than **Allow users to access any third-party apps**, Google can block people where it would otherwise show its consent screen, the prompt asking a person to allow the app. Anyone blocked stays out of the Claude Console until the administrator allows it. An administrator who restricts Google services might need to allow it too.

The developer asks IT to check the setting before launch week.